The "Link your Claude organization" button starts the Linked billing flow in Claude Platform OAuth (beta), through which a customer pays for a product's Claude usage with its own Claude organization. A user at the customer's company clicks it in the product, and the browser sends the click to the product's back end. The back end redirects the browser to Claude's approval page on `auth.claude.com`, where the user signs in and approves the app.